**What remains of a beta reply after the tool blocks are handled (C#)**

Handling every tool and MCP block still leaves part of a beta Claude response uncovered. The block union in the Anthropic C# SDK counts 18 variants in all, and six of them belong to neither group. Ordinary text maps to `Text`, and thinking maps to either `Thinking` or `RedactedThinking`. The other three are `ContainerUpload`, `Compaction` and `Fallback`. Each is reached through its `TryPick*` method on `BetaContentBlock`.

```csharp
foreach (BetaContentBlock block in resp.Content)
{
    if (block.TryPickCompaction(out BetaCompactionBlock? c)) { /* one of the six */ }
}
```